**How can I check whether someone is an admin of a Workspace through the Claude API?**

We have a teammate whose access I want to confirm from a script. I know their user ID and the Workspace ID. What tells me their role?

**Answer:** Call Get Workspace Member, a beta organization endpoint of the Claude API, and read the `workspace_role` field of the result. The route is `GET /v1/organizations/workspaces/{workspace_id}/members/{user_id}`:

```bash
curl https://api.anthropic.com/v1/organizations/workspaces/$WORKSPACE_ID/members/$USER_ID \
    -H 'anthropic-version: 2026-10-21' \
    -H "Authorization: Bearer $ANTHROPIC_API_KEY"
```

The returned `BetaWorkspaceMember` object includes `workspace_role`, which holds the role that this user has in the Workspace you named. In the example response the field reads `"workspace_role": "workspace_admin"`, alongside `type`, `user_id` and `workspace_id`.